**Local writes can't be disabled while mirroring to a store**

Mirroring a Claude Agent SDK transcript to an external `SessionStore` depends on entries being written to local disk, since the copy sent to the store is built from them. Switching those writes off would leave nothing to mirror, and the TypeScript SDK rejects the combination by throwing at startup. Python apps don't face this conflict, because their SDK offers no matching setting. The TypeScript option to leave out whenever `sessionStore` is set is `persistSession: false`:

```typescript
options: { sessionStore: store } // do not add persistSession: false
```